Group overrides for plugin preferences are available to admins on Claude Enterprise plans. An organization's plugin marketplace assigns each plugin a preference: "Installed by default," "Available to install," "Required," or "Not available." Enterprise admins can override these preferences for specific groups. For example, a plugin can be auto-installed for one team while it's hidden from everyone else.